**The HubSpot connector for Claude Tag**

The HubSpot connector gives Claude Tag read access to three kinds of HubSpot data: pipelines, deals, and contacts. After an admin connects it, Claude can pull the state of those records in any channel where the connector is on. Claude reaches HubSpot with a credential of its own, a private app token created in HubSpot, so the access does not come from any one person's login.